**Identifiers in an Inference hooks exchange**

Inference hooks, available only to Claude Enterprise organizations, let an organization run an AI security server: an HTTPS service that Anthropic calls with a signed `POST` for each governed request and that answers with an allow or deny verdict. Two identifiers tie those exchanges to the records an organization keeps, and they do different jobs.

The first comes from Anthropic. Every delivery carries a `webhook-id` header whose value is unique to that delivery. The same value appears in the request body as `request_id`, so code that has only the parsed body and code that has only the headers are looking at one identifier. When a connection attempt fails, Anthropic retries once, and the retry reuses the original `webhook-id`. Uniqueness per delivery combined with reuse on retry is what makes the header usable as an idempotency key: a server that sees a value twice knows it is seeing the same delivery and can deduplicate. A server that records its verdicts should use `webhook-id` as the key of those records.

The second identifier, `reference_id`, comes from the AI security server, which returns it with a verdict. Anthropic records each denial in the Activity Feed as an `inference_hooks_request_denied` compliance activity, and that activity includes the `reference_id` the server sent back. Saving each verdict together with its `reference_id` therefore lets the organization match a denial in the feed to the corresponding entry in its own system.

A verdict record ends up holding both values. `webhook-id` identifies which delivery the record belongs to, and `reference_id` is the column on which Activity Feed denials are joined.